**Questions and Answers on AIG and Anthropic**

**Who is AIG?**
AIG is a global insurance organization whose customers, both businesses and individuals, are in over 200 countries and jurisdictions. It helps them protect assets and manage risks. Anthropic's customer case study "Reinventing commercial underwriting" is about the company.

**What does AIG's leadership expect from AI?**
President and CEO Eric Andersen said of the work with partners like Anthropic that "it has to create value for clients and colleagues." In his words, "Every workflow we build should help our colleagues work faster, smarter and more consistently, while improving the experience and outcomes for our clients." He listed sharper underwriting, more responsive claims service and faster turnaround times as part of what that means.

**What results has one AIG business reported?**
AIG Lexington's Middle Market Property business used Underwriting by AIG Assist, the tool AIG built with Claude to process submissions, or requests for coverage. According to the case study, as of March 31, 2026, its quoted submissions had risen 30%, its time-to-quote had fallen 55%, and its submissions bound, those where coverage was committed, had risen 40%.

**Was AIG considering AI agents for underwriting?**
Yes, as an area of exploration. The case study says AIG was exploring teams of purpose-built agents, built and deployed with Anthropic's help, that could amplify its underwriting teams. In one scenario under consideration, three agents would separately handle submission intake and data extraction, risk checks against underwriting guidelines, and pricing benchmarks against portfolio targets. A collaboration agent would combine their work, with every decision overseen by underwriters.